**Why some plugin names are missing from exported Claude Code events**

An organization sending Claude Code's OpenTelemetry events to its own backend may see real names for some plugins, while others appear as `third-party` in the plugin loaded event or have no name fields in the plugin installed event. Setting `OTEL_LOG_TOOL_DETAILS=1` removes that masking. Without it, the difference between a named and an unnamed plugin comes from the catalog it belongs to, specifically its marketplace tier: official, community or third-party.